The role `roles/claude.admin`, known as Claude Admin, is what a person needs in order to set up an organization's own encryption key on Claude Models on Google Cloud (Anthropic managed). That person works with a key in Google Cloud KMS, the key service this product uses. Anthropic then encrypts certain data at rest with the key, an arrangement named customer-managed encryption keys (CMEK).